Priyanka leads security for a logistics company, and her current process is a quarterly review that ends in a spreadsheet of vulnerabilities. Nobody updates the spreadsheet, so three months later she cannot say which problems were fixed and which are still in production.

Her company is on a Claude Enterprise plan, which makes Claude Security an option. Claude Security is a capability built into Claude, available in beta for users on Enterprise plans. It covers three jobs that her spreadsheet cannot. It continuously watches codebases for security vulnerabilities, it tracks each finding (a reported issue) until that finding is fixed, and it suggests targeted patches. The patches are suggestions for human review, so Priyanka's engineers still look at each one. Claude Security helps teams find and fix issues that traditional methods often miss.